**Anthropic Terraform provider 0.5.0**

Version 0.5.0 of the Anthropic Terraform provider was released on 2026-12-21. Its changelog holds one entry, listed under Features with the `api` scope: the release removed the endpoint that deletes Admin API keys. The provider, installed from the Terraform Registry with `source = "anthropics/anthropic"`, manages an Anthropic organization and Claude Managed Agents resources as code. It is in public beta, and Anthropic says continued development may bring breaking changes that require configuration updates.